**Q: Which files do I touch to add my own house-style check to the Anthropic Java SDK's detekt rules?**

Adding a rule to `anthropic-java-detekt-rules` in anthropics/anthropic-sdk-java takes five steps:

1. Write the rule class at `src/main/kotlin/com/anthropic/detekt/YourRule.kt`.
2. Register it in `AnthropicRuleSetProvider.kt`, in alphabetical order.
3. Add a default `active: true` entry to `src/main/resources/config/config.yml`, also alphabetically.
4. Enable it in `config/detekt/detekt.yml` under `anthropic:`, with any `excludes`.
5. Add a test to `AnthropicRulesTest.kt`, using `compileAndLintWithContext(env, ...)` if the rule is annotated with `@RequiresTypeResolution`.

Once those five are done, run `./scripts/detekt-baseline` and commit the updated baselines, which are the `config/detekt/baseline-*.xml` files of pre-existing violations.